**Claude Models on Google Cloud (Anthropic managed): the worker is yours to write**

Claude Models on Google Cloud (Anthropic managed) is a platform where Anthropic operates Claude Managed Agents (beta). Choosing a self-hosted sandbox there has two consequences for the worker, the program that executes the agent's bash and file tool calls on your machines. You write it yourself instead of running a prebuilt worker. It also authenticates with the platform's credentials, not with an environment key.